Chat tabs and proposed diffs in the Claude Code VS Code extension changed in version 2.1.336. A diff's Accept and Reject icons and commands now work after a click into the diff, and Ctrl/Cmd+W in the chat closes the chat. On each change in a proposed diff, the trash icon became a chevron that folds the bar. The gutter icon unfolds the bar again.